**Q: I'm new to AI agents and keep seeing "prompt injection" in discussions of Claude in Chrome. What is it, in plain terms?**

It is an attack in which malicious actors hide instructions inside content that an AI agent reads, such as a web page, an email, a document or a form field. You may never see those instructions, but they try to trick the agent into acting against your wishes and doing something you never asked for.

Anthropic gave an example when it made Claude in Chrome generally available in August 2026. Suppose you ask Claude to draft replies to your emails. A hidden instruction in one message could tell Claude to forward your other emails to the attacker instead.